**Plain-text equations from Claude for a terminal app**

*Building a command-line tutor on the Claude API. Formulas show up as things like `\frac{1}{2}`, which my terminal prints raw. Why, and can I get `1/2` instead?*

That notation is LaTeX, a markup language for math. Current Claude models, including Claude 4.6 and later models and Claude Haiku 4.5, default to it for mathematical expressions, equations and technical explanations. To get plain text, add these instructions to your prompt:

```text
Format your response in plain text only. Do not use LaTeX, MathJax, or any markup
notation such as \( \), $, or \frac{}{}. Write all math expressions using standard text
characters (e.g., "/" for division, "*" for multiplication, and "^" for exponents).
```

The prompt both rules out the markup and names the replacement characters, so it asks for forms like `1/2`, `3*x` and `x^2`.